A platform engineer at a logistics company is drafting Claude Code's managed settings. He worries that someone will send only the usage numbers, or only the event logs, to a private collector, so his draft repeats an address for each kind of data.

The repetition is unnecessary on Claude Code v2.1.217 or later. Setting the generic `OTEL_EXPORTER_OTLP_ENDPOINT` in managed settings makes Claude Code remove every developer-set per-signal endpoint, meaning a variable that covers one signal only, such as `OTEL_EXPORTER_OTLP_METRICS_ENDPOINT` or `OTEL_EXPORTER_OTLP_LOGS_ENDPOINT`. One entry is enough:

```json
{
  "env": {
    "OTEL_EXPORTER_OTLP_ENDPOINT": "https://collector.example.com:4317"
  }
}
```

After that, a developer can't aim a single OpenTelemetry signal at a different collector. Sessions that export to the Enterprise Admin Console's collector are outside this rule; their destination is changed in the console's **OTLP endpoint** field.